**Q: Which policy changes does openshell-policy prove, and against what?**

All of them are checked against base plus ceiling, the signed limit on an agent kind's network access, in the openshell-policy reference (anthropics/claude-quickstarts). `grow` proves the OpenShell gateway's candidate effective policy, rejecting a proposal that exceeds the limit and leaving an unproven one for a person. Promote, which adds starting grants, proves each new grant alone with base and the current grants and skips one that fails, then proves all new grants together, writing nothing on failure. Shrink, which removes grants, proves base plus new grants against base plus old grants first and against base plus ceiling second, also writing nothing on failure. `make check` or CI proves base plus current grants and exits non-zero on failure.